Grouping a streamed Claude request with the spans opened while its output is being read requires a parent that you create. Open your own OpenTelemetry span around the call and the read loop together, and the request and the loop's spans are grouped under it. The extra span is needed because anything started during the read is a sibling, never a child, of the Anthropic SDK's `anthropic.messages.create` span.